**I'm a bit wary of adding things I can't undo. How involved is installing a Claude Cowork plugin, and can I get rid of it later?**

Installing a Claude Cowork plugin takes a single click, in which you approve the plugin. After that approval, you can use its skills, the step-by-step playbooks it contains, either individually or chained together in a workflow. The choice is reversible. At any time you can go to settings and either disable the plugin or remove it.